A studio designer on a Claude Team plan works with a freelance copywriter who has a personal Claude plan. The copywriter wants the designer's plugin for writing brand-voice briefs, but she isn't a member of the studio's organization and has no reason to join it.

**Share** is the wrong tool here, because it reaches only members of the sharer's organization. For someone in another organization or on a personal plan, the way to hand over a Claude plugin is the file itself. The designer sends either the `.plugin` file or a zip of the plugin, and the copywriter adds it with **Add > Upload plugin**.

What the copywriter ends up with is a separate plugin on her own account. The same steps work for a client or partner who belongs to a different Claude organization.